**We already have a commitment with Anthropic. Can that go toward Rubrik Code Guardian, and where do we buy it?**

Yes, it can. Rubrik Code Guardian, an AI code security service powered by Claude, is available through the Claude Marketplace, and its listing there states: "If you have an existing Anthropic commitment, you can apply it here." The listing page offers a "Request to buy" option. It also invites buyers to contact the team to find the right path for their organization.